"Do we have to build our own admin dashboard?" asks the lead of a team making a warehouse voice assistant. They bought Claude through Claude Platform on AWS, the Anthropic-operated offering billed by AWS, and want a place to browse uploads, jobs, and spend.

No build is needed, because Claude Platform on AWS uses the standard Claude Console at `platform.claude.com`. After a sign-in that starts in the AWS Console, the Claude Console scopes to the team's Claude Platform on AWS organization. An **Account managed by AWS** indicator in the bottom-left of the sidebar confirms this.

From there the team gets usage analytics, cost breakdowns, rate limit visibility, and workspace management. It also gets pages for files, Agent Skills, batch jobs, and Claude Managed Agents resources: agents, sessions, environments, credential vaults, memory stores, and webhooks.